**What's the signature of the approval callback for the computer toolset, and where do I plug it in?**

In the beta computer toolset of Anthropic's SDKs, the callback is `confirm`. It takes a `BetaComputerConfirmContext` and returns a boolean. Python imports that type from `anthropic.tools.computer`; TypeScript gets it from `@anthropic-ai/sdk/helpers/beta/toolsets`. The tool's name is `context.member` and its input is `context.input` (`ctx.member` and `ctx.input` in TypeScript). Hand the function to your driver's constructor. Below, `MyDesktop` is your driver class, `display` your desktop wrapper, and `ask_user` your own prompt function:

```python
from anthropic.tools.computer import BetaComputerConfirmContext

def confirm(context: BetaComputerConfirmContext) -> bool:
    return ask_user(f'Allow the "{context.member}" tool?')

desktop = MyDesktop(display, confirm=confirm)
```

TypeScript uses `new MyDesktop(display, { confirm })`.